Claude's in-line visualizations are interactive charts, diagrams and other visuals that Claude creates directly inside its chat responses. Anthropic announced the feature for the Claude apps on March 12, 2026, in a post titled "Claude now creates interactive charts, diagrams and visualizations." At that announcement the feature was released in beta, in Claude's chat conversations.